**Q&A: The Dash0 plugin for Claude Code**

*Is there a plugin that lets me monitor what happens in my Claude Code sessions? I keep seeing the name Dash0 and I'm not sure what it is.*

Dash0 makes a plugin, also named Dash0, that is listed in the Claude plugin marketplace on claude.com. Its job is OpenTelemetry observability for Claude Code sessions. OpenTelemetry, often shortened to OTel, is the telemetry standard that the plugin uses, and observability here means being able to see what went on during a session. According to Dash0's listing, the plugin records session activity as OTel traces. The marketplace entry names Dash0 as the maker and includes a link to view the plugin's source.

*I want to see how many tokens my Claude Code sessions burn through. My understanding is that the Dash0 plugin only logs errors, so it wouldn't help. Is that correct?*

No, errors are only one of four things it records. The Dash0 plugin for Claude Code captures tool calls, LLM invocations, token usage, and errors from Claude Code sessions, so token usage is included. LLM invocations are the calls made to the large language model. All four kinds of data are captured as OpenTelemetry (OTel) traces, according to Dash0's listing in the Claude plugin marketplace.

*We already run an OpenTelemetry-compatible backend. The Dash0 plugin can send Claude Code telemetry there, right?*

Yes. The Dash0 plugin for Claude Code gives you two choices of destination: Dash0 itself, or any OpenTelemetry-compatible backend. The backend is the system that receives the telemetry, which in this case consists of OpenTelemetry (OTel) traces from Claude Code sessions. Dash0's marketplace listing on claude.com words it this way: "Send telemetry to Dash0 or any OpenTelemetry-compatible backend." The stated condition is OpenTelemetry compatibility, so a team whose existing backend meets it can direct the plugin's traces there.